A head of analytics at a hotel group hears a complaint from the commercial director: she asked two analysts for the same revenue figure and received two different numbers. Each analyst had written SQL from a slightly different definition.

One analyst on the team has already customized `/write-query`, the skill in Claude Cowork's Data plugin that reads the warehouse model, writes the SQL and answers the business question. That customized skill now carries the team's warehouse model, its certified metrics and its answer format.

The fix is to share that skill with the rest of the team. Once it is shared, every analyst writes SQL against the same definitions, and the business gets the same number no matter who they ask. The version to share is the customized one, since the plugin's original skill is only a starting point.